A documentation generator produces reference manuals so long that they exceed 128K tokens, the synchronous Messages API output limit on models such as Claude Haiku 5.5 and Claude Mythos 5.2. The developer stitches partial outputs together and would like to stop.

The Message Batches API offers a beta option. Sending the `output-300k-2026-03-24` beta header allows up to 300k output tokens on these models: Claude Opus 5.5, Claude Opus 5, Claude Sonnet 5.5, Claude Sonnet 5, Claude Haiku 5.5, Claude Opus 4.8, Claude Opus 4.7, Claude Opus 4.6 and Claude Sonnet 4.6.

Three conditions go together: the request uses the Message Batches API, carries the header, and names a listed model. Claude Mythos 5.2 is not on that list, so a manual that needs 250k tokens in one output should go to a listed model.